**Anthropic MCP tunnels: workspace and availability**

An Anthropic MCP tunnel, which lets Anthropic reach MCP servers inside a private network, belongs to a workspace, namely the workspace of the workload identity federation token that is used. Availability is limited as well: tunnels work only for organizations that Anthropic has enabled. Both conditions apply when a tunnel is accessed through the `anthropic_beta_tunnel` data source in the Anthropic Terraform provider.